`planetscale_get_insights` and `planetscale_search_documentation` are two tools in the PlanetScale connector for Claude. The first retrieves PlanetScale Insights data, which the connector's marketplace listing names alongside organizations, databases, branches and schema as something the connector gives access to. The second searches documentation. They sit in the same tool list as the connector's tools for queries, regions, cluster sizes and invoices.